**Canvas API and Raw Data Pipe in the Zoom Video SDK for Windows**

The Canvas API and the Raw Data Pipe are the two rendering routes that the Zoom plugin's UI Integration Guide assigns to Windows UI frameworks using the Zoom Video SDK. With the Canvas API, the SDK renders the video itself, and this is the route for Win32 apps. With the Raw Data Pipe, the app does the rendering, and WinForms apps take this route. WPF apps use the Raw Data Pipe too, combined with BitmapSource.